**Before I pick names for a batch of new custom tools in Claude Managed Agents, are any names off limits?**

Three kinds are. In Claude Managed Agents (beta), a new custom tool's name can't:

- start with `mcp__`
- start with `ant__`
- match the name of a built-in agent tool

The built-in names are `bash`, `read`, `write`, `edit`, `glob`, `grep`, `web_fetch` and `web_search`. A request that breaks the rule returns a 400 error. So a custom code-search tool called `grep` is rejected, as are `ant__notes` and `mcp__tickets`, while a name such as `db_query` breaks none of the three rules. Check the whole batch against this list before you send the request.